`agent.*` events and `span.outcome_evaluation_*` events share the session event stream in Claude Managed Agents (beta) but cover different actors. An outcome is a description of the end result plus a rubric that a grader scores the work against. The `agent.*` family, which includes messages and tool use, shows the agent's progress toward that outcome. The `span.outcome_evaluation_*` family shows the grader's feedback process and how many iteration loops have run. A session without an outcome emits no `span.outcome_evaluation_*` events, since they are produced only for outcome-oriented sessions.